`groups` is the key in the Discord plugin's `access.json` that lists the guild (server) channels in which the bot is active. It is an object, and each of its keys is a channel snowflake, the numeric ID of the channel and not of the guild. When `groups` is an empty object, the bot is DM-only. The plugin, from anthropics/claude-plugins-official, links a Discord bot to Claude Code. One enabled channel looks like this:

```jsonc
"groups": {
  "846209781206941736": {
    "requireMention": true,
    "allowFrom": []
  }
}
```